An apartment-hunting agent clicks through rental sites, and its developer copied the custom tools' options onto the browser entry. The Claude API answered with an `invalid_request_error`.

`browser_toolset_20260801` and `computer_toolset_20260801` are client toolsets: one `tools` entry declares a fixed set of member tools, and your application runs the calls. Both follow these rules:

- `strict` and `input_examples` aren't supported.
- `allowed_callers` accepts only `["direct"]`.
- `cache_control` goes on the toolset entry, not in member `configs`.
- `defer_loading` is set per member inside `configs`, never on the entry, with the same value for every enabled member.

This entry is valid:

```json
{
  "type": "browser_toolset_20260801",
  "configs": {
    "javascript_exec": { "enabled": true }
  },
  "cache_control": { "type": "ephemeral" }
}
```

If the members defer, leave `cache_control` off the entry and put the breakpoint on a non-deferred tool.